A GitBook change request has an authoring side and a reviewing side, and the GitBook plugin for Claude gives each its own skill over the same operations. Authoring belongs to cr-create. Reviewing change requests from the agent, by way of the GitBook MCP server, is the job of its companion skill, cr-review.